The 30-day rolling log window is Anthropic's recommendation for customers of Claude in Microsoft Foundry. It means logging activity so that at least the most recent 30 days are covered at any time. Thirty days is the suggested minimum, so a longer window also fits. The recommendation has two purposes: understanding usage patterns and investigating any potential issues.